**Q: We just installed the commercial-legal plugin and no lawyer has set our NDA positions. A clean-looking NDA can still come back GREEN, can't it?**

No. The nda-review skill in Anthropic's commercial-legal plugin (claude-for-legal repository) tells Claude to check for an attorney-reviewed `## NDA triage positions` section in your practice profile before issuing GREEN, the result that routes an NDA to signature. GREEN cannot be issued against default or absent positions, because it is the only path to signature without lawyer review.

The skill explains the rule in the message it gives the user: "Issuing GREEN against defaults means a non-lawyer set the positions the next non-lawyer relies on."